**I've used the Zoom plugin for Claude for a while, and as I remember it, the Electron module map keeps `zoom_setting_recording` under Settings rather than next to `zoom_meeting_recording`. Right?**

Yes. The Electron Meeting SDK module map, the grouped list of Zoom Electron SDK module reference files in the partner-built Zoom plugin (anthropics/knowledge-work-plugins), puts `zoom_setting_recording` in the "Settings" group. That group has five modules: the `zoom_setting` module plus `zoom_setting_audio`, `zoom_setting_video`, `zoom_setting_share` and `zoom_setting_recording`.

Their file names are `module-zoom_setting.md`, `module-zoom_setting_audio.md`, `module-zoom_setting_video.md`, `module-zoom_setting_share.md` and `module-zoom_setting_recording.md`. The similarly named `zoom_meeting_recording` module is listed separately, under "Core meeting controls".